Someone preparing to put `@Claude` into a team's Slack channels will find the instructions on claude.com, which hosts the documentation for both setting up and using Claude Tag. The address https://claude.com/product/tag leads to the product page for Claude Tag, the Slack integration offered on Team and Enterprise plans in which channel members assign tasks to `@Claude` in threads.